**Reading `errors.jsonl` against the baseline**

`errors.jsonl` shows how healthy the infrastructure was during a round of eval hill-climbing on a Claude-powered app, covering retries, timeouts and served-model mismatches. The reference point is the baseline's error profile. A round that departs grossly from it does not yield a comparable data point, so it is voided and run again.